Preparing a film festival's program means writing synopses, checking running times and drafting venue notes. The festival's developer has a lead assistant print "pass this to the synopsis writer", and a script watches for that phrase and forwards the text.

Claude Managed Agents (beta, header `managed-agents-2026-04-01`) has a configuration field for delegation. Setting `multiagent` on an agent (`Multiagent` in the C# and Go SDKs) lets it hand work to other agents, either as subagents or in dynamic workflows. The same field optionally lets the agent consult an advisor model. The field is not required, and an agent created without it comes back with `"multiagent": null`.

One default deserves attention. With the `multiagent_20261001` type, dynamic workflows are on unless you disable them. If the festival wants its lead agent to use subagents without dynamic workflows, the developer has to turn the workflows off.